**Set `mount_path` or leave it out? A decision guide for Claude Managed Agents**

In Claude Managed Agents (beta, header `managed-agents-2026-04-01`), a file uploaded through the Files API reaches the agent as an entry in the session's `resources` array. The entry's `mount_path` field chooses where the file appears in the sandbox, and it is optional. On Amazon Bedrock, sessions get files without the Files API.

*Set it when your instructions name a location.* A prompt that tells the agent to open a particular file needs a location known in advance. Write the value as an absolute path, beginning with `/`. That slash does not mean the top of the sandbox's filesystem, because every `mount_path` is rooted under the session's uploads directory. A value of `/logs.tar.gz` puts the file at `/mnt/session/uploads/logs.tar.gz`, and that longer path is the one the agent reads.

*Leave it out when the exact location does not matter.* The file then lands at `/mnt/session/uploads/<file_id>`. Make sure the uploaded file has a descriptive name so the agent can identify it.

The two choices look like this in the Python SDK:

```python
resources = [
    {"type": "file", "file_id": "file_abc123", "mount_path": "/logs.tar.gz"},
    {"type": "file", "file_id": "file_def456"},
]
```

The first entry is an archive. Formats such as `.tar.gz` and `.zip` can be mounted as they are, and the agent can extract them using bash. For a prompt like "unpack `/mnt/session/uploads/logs.tar.gz` and summarize the errors," an explicit `mount_path` is the better fit. The second entry has no `mount_path`, so its file sits directly in the uploads directory under a file ID.